A freelance translator suspects that several clients are late paying. Some are billed once, a couple on a recurring schedule, and he wants to see who owes what and for how long before he sends reminders.

For money coming in, the Xero plugin for Claude offers four tools: `get_invoices`, `show_invoices_summary`, `get_repeating_invoices` and `get_aged_receivables`. Receivables are amounts that customers owe, and an aged view sorts them by how long they have been outstanding. Checking outstanding invoices is one of the uses that the plugin's Claude marketplace listing names. The translator can ask Claude about his unpaid and recurring invoices in Xero and decide whom to chase. Because the connection is read-only, Claude can look up those invoices but cannot edit them.